`network.allowLocalBinding` is written per session in Anthropic Sandbox Runtime (srt) on Windows (alpha), but the loopback mode it names belongs to the machine. Every session on that machine, in every application that uses the install, must ask for the mode that was installed, whether loopback open or loopback closed. As a result, two applications that need different values cannot share a machine.